**Folding a thin pair without merging it first**

Sometimes a merged agent would plainly be turned into a skill and tools in the main agent right after it was built. When that is so and both subagents are thin, the intermediate merge can be left out and the two folded directly into the main agent, with the whole move treated as a single change measured by a single eval run. Anthropic's single-agent-loop-kit permits this in its merge step, pointing to step 3 as the route.